A help-desk technician at a logistics company gets a ticket: web search in the Claude Office add-in is missing on a document that the company's rule was never meant to cover. The rule is an `access_policies` statement that denies `web_search` on an `open_file` resource, meaning it is scoped to the document the user has open.

The behavior can be by design. A feature named in an `open_file` statement stays off, whether or not the document matches, until the add-in has read the open document's sensitivity label. If the label can't be read, the feature stays off.

While checking the policy, the technician should know the scoping limits. A statement with no resource works with any action slug, and every slug can be scoped to `open_file`. The `uploaded_file` type, which refers to an attached file, is evaluated only for `file.upload`.